**I thought system messages were configuration, so I regenerate the mid-conversation ones from templates on each request. Is that a problem for Claude API thinking blocks?**

It is. A `role: "system"` message sitting inside `messages` is history like any other turn, and preserved thinking checks that the history before a replayed `thinking` block has not changed.

Re-rendering such a message in place is diagnosed as `system_block_rerendered`. Dropping several of them is diagnosed as `system_blocks_stripped`, which happens, for example, when a sub-agent's transcript is replayed without its system messages. Transcript stores that don't keep system messages are the usual lead.

Save each system message with the transcript when you first send it, then replay it verbatim on every later request.